**A secret that shouldn't be passed around or committed**

Pasting a credential into a chat for a colleague, or leaving it in a checked-in script, exposes something that remains valid even after the person who made it has left the company. Both habits are ruled out for the Enterprise Admin API key: don't share it, and don't put it in source control. The key is owned by the organization and authenticates calls to the Claude Tag API, the Claude Enterprise beta that configures and audits Claude's behavior in Slack.